An operations director hears that some startups let all staff build software, and she wonders whether her marketers would end up approving code changes. "The Claude Code guide for startups" (August 20, 2026) examined how its "everyone ships" principle worked in practice and found that a division of labor still existed. Marketers still focused on marketing and developers still focused on developing. What was open to everyone was the first step: taking an idea to a working prototype, or going from 0 to 1.

The guide also found that the most effective startups built mechanisms to make these contributions systemic rather than leaving them to chance or individual ambition. It describes three. Creating connections gives employees access to Claude Code and the tools they need. Standup showcases give ideas a chance to be prioritized. Sharing skills, which are reusable instruction files, keeps development aligned.